**Q: I heard prompt audits raise accuracy. Can I promise my manager that for our upgrade to Claude Sonnet 5 from Claude Sonnet 4.6?**

Promise savings rather than accuracy. A prompt audit strips patterns written for an older model out of the system prompt. Anthropic tested one on 44 support tickets with deterministic grading in August 2026. For the Claude Sonnet 4.6 to Claude Sonnet 5 migration, the audit took 14% off the cost per ticket at the same accuracy, and the Sonnet accuracy differences were within noise. The gain you heard about came from a different migration in that evaluation: Claude Opus 5, running prompts written for Claude Opus 4.8, went from 92% to 97% correct.